**What order do events arrive in during a Claude Managed Agents turn with message previews on?**

A turn in Claude Managed Agents (beta) opens with one `session.status_running` event. If the turn completes normally and the connection has opted in to `agent.message` previews with `event_deltas[]`, each model request then produces this sequence:

1. `span.model_request_start`
2. `event_start`
3. The `event_delta` events
4. The buffered `agent.message`
5. `span.model_request_end`

The status event appears once per turn, whereas the five steps recur for each model request. There is one `event_delta` per text fragment, and the previewed portion is interleaved with the connection's other buffered events.